**Top-level shape of the List Connector Request Requesters response**

List Connector Request Requesters (`GET /v1/organizations/connector_requests/{directory_connector_id}/requesters`) is a Claude API endpoint that lists the members who asked for one connector from the connector directory. A 200 response is a JSON object with two top-level fields: `data`, an array of requester entries, and `next_page`, a pagination token that is a string or null. The endpoint belongs to the Connectors API, which is in beta, requires the header `anthropic-beta: ce-connectors-2026-09-16`, and is available to Claude Enterprise organizations only, excluding those with HIPAA readiness enabled.

```bash
curl https://api.anthropic.com/v1/organizations/connector_requests/$DIRECTORY_CONNECTOR_ID/requesters \
    -H 'anthropic-version: 2026-10-21' \
    -H 'anthropic-beta: ce-connectors-2026-09-16' \
    -H "Authorization: Bearer $ANTHROPIC_API_KEY"
```